**Decision guide: four pairs of similar input members in browser use**

Several members of the browser use tool (`browser_toolset_20260801` in the Messages API) look interchangeable at first. The tool is a client toolset, so your application implements each member that it leaves enabled. A "reference" below means an element tag such as `[ref_2]` from a page read.

**Dragging: `left_click_drag` or the mouse-down and mouse-up pair?** A single call to `left_click_drag` presses at the `from` coordinate, travels to the `target` coordinate, and lets go, which covers moving a volume slider between two points. A custom drag is built from separate calls: `left_mouse_down` presses and holds the left button at a coordinate, and `left_mouse_up` releases it at a coordinate.

**Moving the pointer: `hover` or `mouse_move`?** With a reference in hand, use `hover`, which positions the pointer over an element or a coordinate without clicking. `mouse_move` accepts a coordinate only.

**Filling a field: `type` or `form_input`?** `type` sends a literal `text` string to whatever has focus. `form_input` assigns `value` directly to a referenced form element, and that value is a `string`, `number`, or `boolean`. Checkboxes get a `boolean`. Selects get either an option's value or the text that the option displays.

**Keys: `key` or `hold_key`?** `key` presses a key, a chord, or a sequence, written as `"Enter"`, `"ctrl+a"`, or `"Backspace Backspace"` respectively, and `repeat` (default 1, range 1 to 100) repeats it. `hold_key` keeps a key or chord pressed for a `duration` between 0 and 30 seconds.

These limits are described to Claude but not enforced by the API, so reject out-of-range values in your executor.